For a CI job to authenticate to the Claude Admin API through an `org:admin` federation rule, its SDK client can be built without arguments, as in Python:

```python
client = anthropic.Anthropic()
```

A leftover API key or auth token would win over Workload Identity Federation, so run `unset ANTHROPIC_API_KEY ANTHROPIC_AUTH_TOKEN` first. The client needs the rule, organization, target service account and identity token. Constructor arguments can supply them, or the environment can: `ANTHROPIC_FEDERATION_RULE_ID` (`fdrl_...`), `ANTHROPIC_ORGANIZATION_ID`, `ANTHROPIC_SERVICE_ACCOUNT_ID` (`svac_...`), and either `ANTHROPIC_IDENTITY_TOKEN_FILE` or `ANTHROPIC_IDENTITY_TOKEN`.